A hobbyist writing a small server for a home weather station builds messages by hand in a test script. One message parses as JSON without trouble, but it has no `method` field, and she wonders what her server ought to send back.

Her server speaks the Model Context Protocol (MCP), and version 2026-07-28 of the specification defines `InvalidRequestError` for this case. Its JSON-RPC code is -32600, and it signals that the message is not a valid request object under JSON-RPC 2.0. It applies when required fields such as `jsonrpc` or `method` are absent, and also when those fields hold values of the wrong type.

```json
{
  "code": -32600,
  "message": "Request is missing the method field"
}
```

The wording of `message` here is her own; the specification says it SHOULD be one concise sentence.